Order matters among Claude Code's instruction files, so an `AGENTS.md` takes the position a project file from the same directory would hold. The root's file comes first, each file goes ahead of the first deeper project file, a file with no deeper one to precede follows the last project file, and all of them come before memory. If a higher hook has rewritten the `claudeMd` text and the files handed down are unknown, no `AGENTS.md` is added. These placement rules belong to the `prompt.context` hook of the built-in agents-md mod.